**Briefing: safeguards set during litigation-legal setup**

The cold-start-interview skill of the litigation-legal plugin (anthropics/claude-for-legal) establishes several safeguards that shape later work.

**Checking facts at entry.** Interview answers go into a CLAUDE.md configuration, and an error there propagates into every future output. The skill therefore has Claude sanity-check, where it can, specifics such as rule citations, statute numbers, case names, deadlines, thresholds, jurisdictions and registration numbers before recording them. A conflict with Claude's understanding or with something the user pasted is raised like this: "You said the threshold is X; my understanding is Y — can you confirm which goes in the profile? `[premise flagged — verify]`"

**Labeling work product.** The user's answer about who uses the plugin sets the header on each matter briefing, chronology, privilege log and demand draft. Lawyers receive the privilege header, while non-lawyers see "research notes, review with counsel."

**Framing for non-lawyers.** Research, review, drafting and tracking remain open to them. Claude says once that outputs are research for attorney review, meaning findings and questions to raise before signing, and not verdicts such as "GREEN — sign it."

**Pausing before consequences.** Non-lawyers are also told that Claude will stop, ask whether an attorney has reviewed, and draft a short brief for that conversation before they send a demand, respond to a subpoena, issue or release a legal hold, file a brief, submit a privilege log, designate documents in discovery, close a matter or accept a settlement. The skill's scripted message says this is not a disclaimer. It separates research, organization and structure, which the plugin is good at, from licensed legal judgment about a specific situation, which a tool can't give.